# Worked Example: Starting a Matter Chronology with `/chronology`

An in-house lawyer runs the `/chronology` skill, from the litigation-legal plugin in Anthropic's claude-for-legal repository, in `--matter` mode. The matter's slug, its short identifier, is `acme-v-us-2026`. The skill's instructions lead Claude through these stages.

**Conflicts check.** Claude looks for the slug in `~/.claude/plugins/config/claude-for-legal/litigation-legal/matters/_log.yaml`. The skill calls this gate unbypassable. Had the slug been absent, Claude would have to refuse and send the lawyer to `/litigation-legal:matter-intake`, which runs conflicts and writes the log row. Here the row exists.

**Context.** As in either mode, Claude loads the plugin configuration CLAUDE.md, any prior `chronology.md` for the matter, and files or paths supplied in the session. For this in-house user, `## Landscape` gives document sources, `## Outputs` the work-product header and `## Decision posture` the privilege-flagging rule. (A firm associate's platform and custodians would come from `## Case theory` and `## Document review`.) Matter mode adds the default matter folder pattern and the matter's `matter.md`, which holds the case theory, key facts, key dates and the pivot fact for significance tagging.

**Privilege posture.** The lawyer has screened everything and picks A, "All sources cleared." Extraction will carry no privilege flags, and the discovery-ready output remains marked work product. The header records:

```
privilege_posture: A-cleared
```

A choice of `B-mixed` or `C-aborted` would also have needed a brief rationale.

**Documents.** Claude takes session-provided file paths, drive links and email exports first. The default folder expanded for the slug comes next, for example `G:/Legal/Matters/acme-v-us-2026`, followed by entries in the `Document storage` table that the matter might touch. If these look thin, Claude says the chronology will be incomplete and asks for key emails, contracts, internal memos or production letters.